An always-allow server is an Inference hooks integration that archives transcripts in real time without policing them. Inference hooks are available only to Claude Enterprise organizations. For every frame, meaning a request Anthropic sends to the server, it returns the same verdict unconditionally:

```json
{"action": "allow"}
```

After sending that response, the server persists the frame.